**Meaning of "agentic work" in unified Claude**

*"Agentic work" in Claude Enterprise. Definition? Example?*

In unified Claude, which combines chat and Claude Cowork, agentic work is where Claude runs code or works with files and returns finished work for the member to review.

Here's an example. A member points Claude to the quarter's budget and actuals. Claude runs the variance analysis and drafts the findings as a one-page memo, which the member then reviews.

Compare that with chat, where the member asks, Claude responds, and the member decides the next step. If the member had calculated the variances first and only wanted help drafting a summary, that would be chat.